**Someone told me batching only discounts the prompt side, and generated tokens stay full price. True for Claude Fable 5.2?**

That's mistaken. On Claude Fable 5.2, the Batch API takes 50% off input tokens and 50% off output tokens. The base rates are $8 per million input tokens and $40 per million output tokens, so batch requests work out to $4 and $20.

As an example, take a workload of 10 million input tokens and 1 million output tokens. At base price it costs $80 plus $40, or $120. Sent through the Batch API, it costs $40 plus $20, or $60. Since output is the more expensive rate on Claude Fable 5.2, the output half of the discount matters most for jobs that generate a lot of text.